**Keeping a headline consistent with the class counts**

A reader spots a headline number that disagrees with a report's own class counts before anything else, and then distrusts the findings next to it. That is the reasoning given in the Claude for Manufacturing plugin for two arithmetic checks: matched must be the sum of exact and normalized matches, and the classes behind the normalized total must add up to it. The `data-consolidate` skill, which joins plant data and classifies unmatched keys, instructs Claude to run both checks on its figures block of computed counts before any report text is drawn from that block.